**As an owner of our Claude Enterprise org, I assumed the Sign out everywhere button would work for me too. It's my own phone that's gone. What do I use?**

Use your account settings in claude.ai. An owner can't apply **Sign out everywhere** to their own account, so owners end their own sessions from there.

The action is meant for other members. It sits on the Members page of claude.ai organization settings (https://claude.ai/admin-settings), and an owner who has no Admin API key can use it in place of the API steps: looking the member up by email and sending the beta `POST /v1/organizations/users/{user_id}/sign_out` request. Whichever route applies, sign out of the identity provider or disable the account there first, or the person holding the phone can sign back in.